An operations engineer has several recurring checks running in his terminal sessions and cannot tell which one is draining his Enterprise plan. In Claude Code v2.1.242 or later, the `/usage` plan breakdown (on Pro, Max, Ultra, Team, and Enterprise plans) includes a Loops part built for this. It gives one row to each of the heaviest `/loop` tasks or other session-scoped scheduled tasks that ran recently in terminal sessions, sorted by total tokens, and it counts the remaining tasks that did not get a row.

From each row he can read how often the task fires, how many runs it has had, the tokens it used in total and per run, and when it last ran. The figures are approximate and come from session history on that machine only.